When Aiko took over infrastructure at a publishing firm, several editors were already members of access groups in the company's Anthropic organization. She wants Terraform to manage those existing memberships without recreating them.

Import handles this. The Anthropic Terraform provider, currently in public beta, supports importing an existing RBAC Group membership as an `anthropic_beta_rbac_group_member` resource, which represents one User's membership in one RBAC Group. The import ID joins two values with a slash, in the form `<rbac_group_id>/<user_id>`: first the ID of the RBAC Group, then the ID of the User. With the `terraform import` command it looks like this:

```shell
terraform import anthropic_beta_rbac_group_member.example_beta_rbac_group_member '<rbac_group_id>/<user_id>'
```

Aiko replaces the two placeholders with the real group and user IDs and uses the resource address from her own configuration.